A CI job that keeps its plan as a build artifact is holding something to guard like a secret. That holds for pipelines running the Anthropic Terraform provider, and it covers saved plans in general plus every state or plan artifact in CI. State itself goes in a remote backend with access limited to the pipeline that applies it. The repository is never the place for state, so no commit should include a `.tfstate` file.